**Checking the Anthropic TypeScript SDK against real runtimes and bundlers**

Real runtimes and bundlers have their own test command in the Anthropic TypeScript SDK's repository. The targets include TypeScript 5.0, browsers, edge, Cloudflare Workers, Bun and Deno. A project in this suite can be marked `knownFailure`, but the CLAUDE.md of anthropics/anthropic-sdk-typescript permits that only once the fix is already being tracked. The file that gets executed is `ecosystem-tests/cli.mts`, and the command that starts it is:

```sh
pnpm test:ecosystem
```